**Q: Stalled eval loop on a Claude app. What categories should I sort failures into?**

Use five root-cause buckets when hill-climbing (iterating against a fixed eval) stops moving the test score:

- **Artifact gap:** the model never had the fact it needed.
- **Grader disagreement:** the output looks correct but is marked wrong, or prompt and rubric ask for different things.
- **Harness / infra:** the case errored before a scorable output existed.
- **Structural:** for example, the content exists in the artifact you are tuning, but the model didn't reach it.
- **Variance:** pass/fail flips between identical-code runs are as large as the change between rounds.

Each bucket calls for a different response, and only the artifact gap bucket is served by continuing with content rounds.